**Q: No SDK here, only the Claude Code CLI in non-interactive mode. Is there a counterpart to `excludeDynamicSections`?**

Yes, the flag is `--exclude-dynamic-system-prompt-sections`. It is the Claude Code CLI's equivalent, for non-interactive mode, of the Claude Agent SDK option `excludeDynamicSections` (`exclude_dynamic_sections` in Python). In the SDK, that option is set on the `claude_code` preset and moves per-user context, such as the auto memory location, out of the system prompt and into the first user message, so identical configurations share a prompt cache entry across users and machines. The SDK option's known tradeoff is that the moved instructions carry marginally less weight in a user message than in the system prompt.